**Q: Our Slack connection in "Ask Your Org" worked fine until this morning. I didn't change anything. What else could it be?**

The change may have happened above your account. In Claude's enterprise search project (the "Ask Your Org" project on Team and Enterprise plans), one of the checks for connected tools that stop working is whether the connector was recently disabled at the organization level. A connector is the link between Claude and a work app such as Slack, and Owners control which apps are connected to the project, so ask an Owner whether Slack was switched off.

On your own side, open Settings > Connectors to verify your authentication status, and try disconnecting and reconnecting the connector that's giving you trouble.